Everything in the object has to be past the retention period, not just some of it. That is the test Anthropic applies before it deletes an object of encrypted prompts, responses, and model reasoning from a Claude Platform customer's Amazon S3 bucket. The period is up to 28 days, counted from the request, and old versions and some objects outlast it. The whole-object rule governs Sealed Safety Data in Enterprise Frontier Safeguards (EFS), which Anthropic offers in beta.